**Who am I really writing for when I edit a skill, and what deserves to go in it?**

The reader is another instance of Claude. Step 4 of the Skill Creation Process in plugin-dev's skill-development skill, which covers editing a newly created or existing skill for a Claude Code plugin, says to remember that the skill is being created for that other instance to use.

The content should therefore focus on information that would be beneficial and non-obvious to Claude. The step names three kinds to consider: procedural knowledge, domain-specific details and reusable assets. For each, the question is whether it would help another Claude instance execute the tasks more effectively.